Not every difference between two Claude API requests endangers earlier thinking blocks. Switching `tool_choice`, setting a new `max_tokens`, adjusting `effort` or repositioning `cache_control` markers leaves their validity alone. Editing the `system` prompt, the `tools` list or a message already in the history is what puts them at risk. The boundary is drawn by the preserved-thinking check. Its model coverage and its failure behavior change from release to release, so both should be looked up for the model in use.